**Leaving updates on when SSH hosts have preinstalled programs**

Holding device updates isn't always required when `sshHostProgramsPreinstalled` is on. An administrator can instead follow every Claude Desktop release promptly by adding its remote server and Claude Code to all SSH hosts, keeping earlier versions in place for devices still waiting to update. Every release counts, since the gap between a host's Claude Code and a device's can grow too wide across several of them. This approach is available from Claude Desktop 19.39161.1 onward.